Three priorities came up when Anthropic asked Sendbird engineer Clara Park where her team was heading next. One aimed at fixes that need no human in the loop, another at spoken conversations in which small delays matter, and the last at agents that recognize what a returning customer has already been through. Park labeled them Zero-Touch Improvement, voice, and memory, ranking the first as the largest. All three were plans for Delight.ai's customer support AI agents.